# Worked Example: A Teacher Plans an AI Fluency Session for Her School

A fourth-grade teacher is asked to lead an AI session for the other teachers in her building. She turns to the Claude Academy course AI Fluency for pK-12 Train the Trainer.

**Materials.** She does not have to design slides or handouts from nothing, because the course supplies a workshop kit that is ready to run. It contains a slide deck, a facilitator guide for that deck, and a learner workbook. The workbook has grade-band exercises, which are exercises grouped by ranges of grades, and that matters to her because her colleagues teach different ages.

**Structure.** The kit is built around the 4D Framework: Delegation, Description, Discernment, and Diligence. The course explores how to bring that framework to a room full of teachers. The arc it describes begins with opening an honest conversation about AI and ends with committing to a real task, so she plans her session to start and finish at those two points.

**Tools.** Some colleagues already use an AI tool other than Claude. She tells them to bring it. Access to an AI tool is recommended for hands-on practice, and although the course examples use Claude.ai, any AI tool will do.

**Self-check.** Before the session she tests herself against the course's three learning goals. Can she explain how the kit relates to AI Fluency for pK-12 Educators? Can she say why educators' voices belong at the center of decisions about AI? Does she know what is in the kit and how to use it to run her own session?